# Decision Guide: Handling `state` in a Zoom OAuth App

These questions follow the OAuth best practices in the Zoom plugin, a partner-built Claude plugin published in Anthropic's knowledge-work-plugins repository on GitHub. The `state` parameter is a value the app generates before redirecting to Zoom and checks when Zoom calls back, which blocks Cross-Site Request Forgery (CSRF) attacks.

**Does the app use User OAuth or Device Flow?**
If so, include `state`. The plugin's rule for these two flows is to always use it.

**How should the value be produced?**
It should be cryptographically random. Timestamps and sequential IDs are ruled out.

**Is there a server-side session?**
Where one exists, keep `state` in it rather than in a client-side cookie, and delete it after verification so that it works only once.

**Is it a mobile app with no server-side session?**
In that case the plugin puts the value in secure storage under the key `oauth_state`:

```javascript
const state = generateRandomString();
await SecureStore.setItemAsync('oauth_state', state);

const storedState = await SecureStore.getItemAsync('oauth_state');
if (receivedState !== storedState) {
  throw new Error('CSRF detected');
}

await SecureStore.deleteItemAsync('oauth_state');
```

The app saves the value first, reads it back in the callback, throws a "CSRF detected" error if the received state differs, and finally removes the stored item.

**Is it a mobile app or a single-page app (SPA)?**
For both kinds, the plugin recommends combining `state` with PKCE, the mechanism that protects against authorization code interception.